Tired of adding one news site after another for his market analysts, Tomás considers opening everything at once. All the analysts want is for Claude to read public articles.

In Claude Desktop on third-party (3P), setting the egress allowlist `allowedEgressHosts` to `["*"]` does allow all hosts, with no sandbox filtering. It also means that whatever Claude reads, including through connectors, can be sent to any public host. For reading alone, the better fit is the entry for Web Fetch only, Web Fetch being the built-in tool that retrieves a URL:

```json
[
  { "host": "*", "tools": ["WebFetch"] }
]
```

This opens public pages to Web Fetch in the Claude tab and keeps those hosts closed to shell commands. It needs Claude Desktop 20.3155.0 or later; earlier versions ignore objects. A list of only objects doesn't limit the built-in browser unless Tomás also adds `"none.invalid"` and leaves `builtinBrowserAllowedDomains` empty.